Plugins stay tool-agnostic, in the template from Anthropic's create-cowork-plugin skill, by writing a `~~category` placeholder in their files. The placeholder stands for whatever tool the user connects in that category, so `~~chat` could mean Slack or Microsoft Teams. A four-column table records each category with its placeholder, included servers and other options:

```markdown
| Category | Placeholder | Included servers | Other options |
| --- | --- | --- | --- |
| Chat | `~~chat` | Slack | Microsoft Teams |
```

The convention and the full table, of which this is one row, are written in the `CONNECTORS.md` file of the `engineering-workflow` example plugin.